A data analyst whose company uses Claude through Amazon Bedrock hits an error when he supplies a very long PDF, and the message leaves him guessing how large is too large. He is also unsure whether the prices shown when choosing a model apply to him.

Claude Code 2.1.31 cleared up both points. Its PDF and request size error messages were improved to show the actual limits: 100 pages and 20MB. The release also removed Anthropic API pricing from the model selector for users of third-party providers, namely Bedrock, Vertex and Foundry, because that pricing was misleading for them.

One more addition in 2.1.31 helps if he quits to split the document. On exit, Claude Code shows a session resume hint explaining how to continue the conversation later.